When an admin in Claude Enterprise moves a current Owner to a custom role that carries an Owner's admin permissions, Anthropic's advice is to put the person in the group before changing their role. The reason given is that the permissions reach members whose role is set to Custom. Those permissions come from Owner access, a setting for custom roles announced in beta on October 20, 2026.